**Q: I do data integration for a living, so the first thing I want to know about any join is the keys. What does data-consolidate in Claude for Manufacturing match records on?**

It keys on six identifiers: part number, production work order, sales order, lot, asset and supplier. These are identifiers the plant already has, which is how the skill links records from the ERP, the maintenance system and the exported files.

The workflow itself joins around five anchors: part, production work order, sales order, lot and asset. Comparing the two lists, supplier appears among the keys but is not one of the five anchors. Keys are normalized before the join, with every rule that fires logged, and any key that still fails to match is classified afterward.